**`owner` decides whether installation preference fields are filled**

`owner` on a Claude Enterprise Plugins API plugin has two forms:

```json
{"type": "organization"}
{"type": "user", "user_id": "user_..."}
```

The first marks an organization plugin, and the second marks a plugin in a member's personal marketplace. For organization-owned plugins, `organization_installation_preference` holds the organization-wide setting, and `organization_installation_preference_inherited` says whether that setting comes from the marketplace's default. Both fields are `null` on member-owned plugins.